**We have a script that stamps a standard policy statement onto every IAM role in our AWS accounts. Will it cause trouble in the account that holds our Enterprise Frontier Safeguards bucket?**

Yes, so exclude those resources from the script. Enterprise Frontier Safeguards (EFS, in beta) customer-owned storage keeps a workspace's Sealed Safety Data in your own Amazon S3 bucket. Once that bucket and its IAM roles exist, four things have to stay as created: the bucket, its bucket policy, its KMS key's policy, and the roles. A statement added to a role is a change to that role, and Anthropic's checks fail when they find one. You're allowed exactly one adjustment, which is setting `ReviewExpiryDays`.